An astronomy club's gallery tool handles two kinds of pictures: telescope shots published on the club website, and fresh captures sitting on a member's laptop. The developer planned to upload every capture to a temporary web host just to have a link.

Claude vision in the TypeScript SDK makes that detour unnecessary. An image travels in a `type: "image"` content block, and its `source.type` selects one of two forms. `"url"` points to the picture by address, while `"base64"` embeds the encoded data in the request itself.

```typescript
// Published shot
{ type: "image", source: { type: "url", url: "https://example.com/image.png" } }

// Local capture
{ type: "image", source: { type: "base64", media_type: "image/png", data: imageData } }
```

Here `imageData` comes from `fs.readFileSync("image.png").toString("base64")`. Either block goes in a user message's `content` array on `client.messages.create`, with a model such as `claude-opus-5-6`.